Checking when each custom role in a Claude Enterprise organization was created or last updated takes one Admin API listing. The response holds objects of type `rbac_role`, and every one has an identifier, a name and two timestamps, like this entry:

```json
{
  "type": "rbac_role",
  "id": "rbac_role_01CdEfGhIjKlMnOpQrStUv",
  "display_name": "Engineering base",
  "created_at": "2026-03-18T10:01:42Z",
  "updated_at": "2026-05-02T08:55:09Z"
}
```

With a `read:members` key, request `GET /v1/organizations/rbac_roles`, or call `client.beta.organization.rbac_roles.list(limit=20)` in the Python SDK.